**Decision guide: how much can exam-forecast tell you from the exams you have?**

The exam-forecast skill (`/law-student:exam-forecast`) in the law-student plugin of Anthropic's claude-for-legal repository forecasts exam emphases from a professor's past exams. What it can offer depends on the materials a student brings.

**If the professor is new and no past exams exist:** The skill cannot forecast. It instructs Claude to say so and to fall back to a syllabus-based list of the subjects covered, and nothing more.

**If you have one or two past exams:** Expect an explicit statement about the small number. The skill's reasoning is that "any pattern inferred from 1 exam is noise." Anything under three exams is flagged as a thin sample, which means pattern inference is weaker.

**If the exams come from different courses taught by the same professor:** Part of the analysis carries over. Question style transfers, and so does the ratio of policy questions to doctrine questions. Patterns tied to a specific subject do not transfer.

**If the uploaded exams show a professor's name:** The skill uses that name to match patterns, because exams from the same professor are the highest-signal input it can receive.

**If the exams carry no name:** Matching falls back to subject and structure. Claude is told not to ask the student to type in the professor's name and to rely on what the materials contain. A student who mentions the name in conversation may do so, but the skill does not prompt for it.

These conditions can combine. Two unnamed exams from different courses, for instance, would be matched by subject and structure, flagged as a thin sample, and informative only about transferable habits such as question style and the policy-versus-doctrine ratio.